Regressions happen: a vulnerability gets patched, then a later commit brings it back. If a subsequent scan catches it, expect in the normal case to see two entries, a fresh open finding for the returned issue and the original still marked fixed. Reopening the original requires a manual action or a request in the project's chat. This is the fix tracking behavior of Claude Security, available in beta for Enterprise plans.